An AI agent, as Anthropic's guide "Building Effective AI Agents" describes it, is like a smart digital assistant that can work independently to solve complex business problems by using tools that connect to real systems. At its core, the guide says, an agent is a sophisticated evolution of large language models that can autonomously direct their own processes and tool usage to accomplish complex tasks.